The path `/mnt/memory/` inside a Claude Managed Agents (beta) sandbox is where an agent finds its memory stores. Anthropic mounts them there when the session uses a cloud environment. With a self-hosted sandbox, the contents are downloaded to the same location, and your worker program, which executes tool calls on your infrastructure, keeps them synced. Self-hosted sessions cannot use memory stores on Claude Platform on AWS or on Claude Models on Google Cloud (Anthropic managed).